**Rollout strategy for an MCP tunnel that runs at its limit**

The rollout strategy is the setting to change on Helm when a Claude Enterprise MCP tunnel has to run at its capacity limit. If you don't have to run there, the fix for a full tunnel is to make room: stop a tunnel client you don't need and keep below the tunnel maximum. On Helm, lowering `gateway.replicaCount` and applying the change is one way to do it.